The `format` prompt in Claude Academy's example MCP (Model Context Protocol) server shows that prompt text can name a tool for Claude to use. It states the goal, gives the document id, asks for structure, and points to the `edit_document` tool. The Python f-string reads in part:

```python
prompt = f"""
Your goal is to reformat a document to be written with markdown syntax.

The id of the document you need to reformat is:

{doc_id}


Add in headers, bullet points, tables, etc as necessary. Feel free to add in structure.
Use the 'edit_document' tool to edit the document. After the document has been reformatted...
"""
```